**Issue tracker reply: "Lower effort broke case 14, please revert"**

Thanks for flagging this. I am leaving the effort change for our Claude app under evaluation for now, and here is the reasoning.

We are running an eval-driven search for a cheaper configuration at equal or better quality, and effort, the setting that controls how deeply Claude thinks, is one of the levers. Case 14 did fail in the run you looked at. A single case cannot decide the question, though, in either direction. On representative benchmark evals, reduced effort did not break a fixed list of cases. The failures shifted from one run to the next, which is summed up as "shallower thinking fails wherever the margin is thin". Case 14 may pass tomorrow while another thin-margin case fails. By the same logic, if case 14 had passed, that would not have shown the lower setting to be safe.

The test we use is aggregate non-inferiority: run the full eval several times, and check whether overall quality at the lower effort is no worse than at the current setting. I will post that comparison once the runs finish, and it will determine whether we keep or revert the cut.

You also asked how far down we plan to go. Savings from effort saturate stepwise. Every further step down recovers less money than the previous step did, and the results become more variable. We will stop cutting inside the noise band, meaning the range of variation the eval shows between runs. These patterns were measured on benchmark evals, so we are verifying them against our own eval and our own model.